All reads, all writes, or some of each: a Claude API request mixing 1-hour and 5-minute cache breakpoints can be charged any of these ways for its cached prefix. All reads result from a 1-hour miss followed by a final 5-minute hit. Only 1-hour and 5-minute writes result from four 1-hour misses and a 5-minute miss. A read, a 1-hour write and a 5-minute write result from a 1-hour hit, three 1-hour misses and a 5-minute miss. The end points of reads, 1-hour writes and 5-minute writes are `A`, `B` and `C`; they coincide in the first case, and `A` is 0 in the second.